**`status`, `key_type`, `name` and timestamps in Retrieve API Key**

Retrieve API Key, the Anthropic Admin API endpoint for looking up one API key by ID with an Admin API key, shows these values in its example 200 response:

```json
"created_at": "2024-10-30T23:58:27.427722Z",
"expires_at": "2024-10-30T23:58:27.427722Z",
"key_type": "user",
"name": "Developer Key",
"status": "active"
```

The example key has the status `"active"`, the key type `"user"` and the name `"Developer Key"`. Both `created_at` and `expires_at` are timestamp strings written in the same form.